Agentic commerce, in which an AI agent handles shopping steps for a person, is the stated goal of one Claude marketplace listing aimed at India. Razorpay describes the goal as covering a diverse set of Indian merchants and the whole path from product discovery to payments. The listing with that purpose is named Shop by Razorpay, and its marketplace page offers an "Add to Claude" link for adding it.